Lucía manages a small design agency and is taking inventory of what a website-building plugin would let Claude touch. She has already noted the operations for publishing apps and for editing files, and she wants to know what is left over.

The plugin is Macaly Cloud, which connects Claude to hosting, databases and tools for building websites and web apps. Its Claude marketplace listing names 20 tools. Apart from those for apps, deployment, files and media, six remain:

```
get_project
list_projects
list_teams
get_messages
run_project_command
skill_info
```

Three have "project" in the name: `get_project`, `list_projects` and `run_project_command`. The other three are `list_teams`, `get_messages` and `skill_info`. The listing presents them as names without descriptions, so Lucía records the six identifiers exactly as written to complete her inventory.